**Leaving the parameter out does not silence reasoning**

Omitting every reasoning setting from a Claude Messages API call does not give you a call without reasoning, since thinking (Claude working through the problem before it answers) is on by default there. Two situations need an explicit setting. To stop the reasoning, send the value below, keeping in mind that it works only for models that accept it. To start reasoning where it begins switched off, set the `thinking` parameter.

```json
"thinking": {"type": "disabled"}
```